**New to this API. In `/v1/organizations/connectors/{connector_id}`, what goes in that last part? The server's name or its URL?**

Neither. The `connector_id` path parameter of the Get Connector endpoint is a string containing the Connector's ID, and Connector IDs are prefixed `mcpsrv_`. A Connector is a remote MCP server that your organization has added. Its `name` and `url` come back as fields in the response, but the lookup itself is by ID, so check that the value you put in the path starts with `mcpsrv_`. Get Connector is part of the Claude API's beta Connectors API for Claude Enterprise organizations and needs the header `anthropic-beta: ce-connectors-2026-09-16`.